**Q: I'm new to this. What order do things happen in when you use the Zoom Probe SDK?**

The probe-sdk skill in the Zoom plugin for Claude describes a common lifecycle of six steps:

1. Initialize `Prober` / `Reporter`.
2. Request media permissions and enumerate devices.
3. Run targeted diagnostics, using `diagnoseAudio` and `diagnoseVideo`.
4. Run the comprehensive network diagnostic with `startToDiagnose` and stream its stats to the UI.
5. Produce a final report and apply readiness gates.
6. Stop and clean up.

In this pattern, permissions and device enumeration come before any diagnostic, the audio and video checks precede the network check, and readiness gates are applied alongside the final report.